**Q: I already call the Claude API directly, but I'm starting to experiment with agents. Will the credits from my Ultra subscription pay for that too, or only for plain API requests?**

They pay for agent work as well. The API credits bundled with Claude Max, Ultra, and Team plans apply to four products: the Claude API, Claude Managed Agents, the Claude Agent SDK, and the playground in the Claude Console. You can test a prompt in the playground and then build an agent with Managed Agents or the Agent SDK, using the same credits throughout.

The boundary is Claude Platform itself, since the credits can't be spent anywhere else. Run your usage in the Console organization that is linked to your plan.